**Q: My plan is to submit the Enterprise Frontier Safeguards application today and let Anthropic's form reject it if we don't qualify. Anything wrong with that?**

The form may not stop you. The Verification Portal, Anthropic's site for applying to programs, can accept an application from an organization that can't use what it asked for, whether that is Enterprise Frontier Safeguards (EFS, in beta), Enterprise Data Controls or the data retention exemption. Check the limits yourself first. Two of them are quick to test. An organization with HIPAA readiness turned on can't get EFS. EFS also can't be combined with some Anthropic access programs, so tell your Anthropic account team or Anthropic support which programs your organizations use.